**A 400 on a Foundry Hosted on Azure deployment of Claude**

On Microsoft Foundry, a Hosted on Azure deployment answers with a 400 when a request uses the Files API, programmatic tool calling, Agent Skills in the Messages API or the code execution tool. These four need a Hosted on Anthropic deployment, where they are GA. Moving to Google Cloud Vertex AI or Amazon Bedrock does not help, as both lack them. The other platforms with general availability are Claude Platform on AWS and the first-party Claude API.